**Q: We're turning off our Claude Approvals organization policy next week, or possibly moving it to another config repo. What cleanup belongs before and after?**

Two jobs come before the change. First, go through your repositories' policy files and remove every `"@name"` reference (a shared local) and `org/<name>` reference (a shared custom classifier) to the current config repository. You can keep a reference if you're moving to a config repository that defines the same name. Second, in each repository that will be left with no rules, check how GitHub treats stale approvals and stop requiring the **Claude Approvals** check.

Then make the change at **Organization settings > Claude Ship**. Once it's done, visit each repository left with no rules and dismiss Claude's approving reviews on its open pull requests.